**The Order of Work in a Zoom Meeting SDK iOS App**

The partner-built Zoom plugin in the anthropics/knowledge-work-plugins repository is a Claude plugin for planning, building and debugging Zoom integrations. Among its skill files is a lifecycle workflow guide for the Zoom Meeting SDK on iOS, stored at `partner-built/zoom-plugin/skills/meeting-sdk/ios/concepts/lifecycle-workflow.md`. The guide describes the life of such an app as a core sequence of six steps, running from launch to cleanup.

1. **App launch and permission strategy.** Work begins here, before the SDK is initialized. The step covers camera and microphone permissions. Preparing the share path also belongs to this step, but the guide marks that part as optional.
2. **SDK initialization and auth callbacks.** This step follows the launch and permission work.
3. **Join/start decision branch.** The flow divides between joining a meeting and starting one.
4. **In-meeting event wiring.** After the join/start branch, the app wires up its meeting events. The guide lists audio, video, chat, share and webinar, qualified by the words "where needed."
5. **Background/foreground transitions and interruption recovery.** The app handles moves between background and foreground and recovers from interruptions.
6. **Leave/end and cleanup.** The sequence closes with leaving or ending the meeting and cleaning up.

Two of the steps carry conditions. In step one, share path preparation is optional, while camera and microphone permissions are listed without that qualifier. In step four, the event types are wired where needed, so the list of audio, video, chat, share and webinar names what may be wired and does not demand all five in every app.